Older does not mean cheaper in the Sonnet family. Paying $3 per million input tokens and $15 per million output tokens buys the legacy model, whereas $2 and $10 buy Claude Sonnet 5.6, its current replacement. For scale, base prices elsewhere in the lineup run from Claude Haiku 5.5 (from $0.10 / $0.50) through Claude Opus 5.6 ($4 / $20) up to Claude Fable 5.2 ($8 / $40). The model carrying the $3 / $15 rate is Claude Sonnet 4.6.